Claude Opus 5.5 was the model Morgan Stanley planned to adopt for its finance break-investigation agent, as of December 18, 2026. That agent, which helps controllers investigate breaks (differences between financial records), had been developed with Anthropic using Claude Sonnet 4.6. Anthropic's article described Claude Opus 5.5 as a more powerful model and presented the move as a plan, not a completed change.